Someone who wants to see `CLAUDE.md` files that are in actual use can find a set of them on GitHub. These are files that people on the team behind the repository use in their own Claude Code setups, and they are shared as-is, without being offered as recommendations. Each one is kept in a separate folder. The place that gathers them is `claude-code/claude-md/` in the repository anthropics/claude-code-playground.